**Reaching IPv6-only hosts from Cowork tasks**

For tools running in the Claude Desktop sandbox to connect to an IPv6-only host during a Cowork task, a Claude for Government admin turns on a setting that starts out off. It applies to Claude Desktop on macOS and Windows, and only on an app release that supports it. The admin can set it for a tenant, an organization, or a group under Config > Access and models, where release 2026.09.10.1 added it as "IPv6 in the sandbox".